**`thread_not_found` twice in a row**

`thread_not_found` is the 404 error code that the Claude Messages API returns when a message thread (beta) can't be continued. The SDK thread helper answers it with a replay, meaning the whole conversation sent in a new thread. If the continue request directly after that replay fails with `thread_not_found` again, the conversation is one the API can't store. A helper created with `continue_unthreaded` then omits `thread` from that turn and from all that follow. A helper without the setting replays the entire conversation on each turn.